**A setting to check when Claude only writes text**

Ingrid, a retired astronomer on a Pro plan, asks Claude to analyze her backyard brightness measurements. Each reply is prose alone, and the science tools she added never come into play.

When Claude doesn't use the Claude Science plugins (Claude Science is in beta), one thing to check on a Pro, Max, or Ultra plan is a setting. Ingrid opens **Settings > Capabilities** and makes sure **Create and edit files** is on. If she doesn't see that label, she looks for **Code execution and file creation**, which is what the same setting is called in some accounts.

Her former colleague, who uses Claude through an observatory's Enterprise plan, would need to ask someone else: on Team and Enterprise plans, an Owner controls this setting.